**Troubleshooting an MCP server on the stdio transport (specification version 2026-07-28)**

In the stdio transport of the Model Context Protocol (MCP), the server runs as a subprocess of the client and exchanges JSON-RPC messages over `stdin` and `stdout`.

*Symptom: the client reads a line from the server that is not a message.* Look for a startup banner or debug print that goes to `stdout`. A server MUST NOT write anything there that is not a valid MCP message. Move the text to `stderr`, where the server MAY write UTF-8 strings for any logging purpose. If the stray data flows the other way, the client is at fault, because it MUST NOT write anything but valid MCP messages to the server's `stdin`.

*Symptom: valid JSON arrives in fragments.* Check whether the serializer indents its output over several lines. Newlines delimit messages, and embedded newlines are forbidden. Each request, notification, or response has to fit on one line.

*Symptom: the client reports failures while every request succeeds.* The client may be treating `stderr` text as a sign of trouble. Informational and debug messages are allowed there alongside error messages, so a client SHOULD NOT assume that such output indicates an error. It MAY capture, forward, or ignore it.

*Symptom: the server process stays alive after the client closed its input.* Once a reasonable time has passed, the client terminates the process by force. POSIX systems typically escalate from `SIGTERM` to `SIGKILL`. Windows has no POSIX signals, so a client there can use `TerminateProcess` or Job Objects.